**Q: Huge reference file in my Claude skill. Any advice?**

If it runs over 10k words, add grep search patterns for it to `SKILL.md`. That is the best practice stated in the skill-creator guide, which Anthropic keeps in the plugin-dev plugin of the anthropics/claude-plugins-official repository.

The advice concerns files in a skill's `references/` directory, which holds documentation that Claude loads into context as needed, such as API specifications or database schemas. The patterns themselves go in `SKILL.md`, the skill's required instruction file, and the threshold is measured in words: the guide's condition is that files are large, meaning more than 10k words.